# Code review: adopting an existing Claude Tag workspace in Terraform

A pull request brings a Slack workspace, configured until now in claude.ai, under the Anthropic Terraform provider. The provider uses the Claude Tag API, a beta for Claude Enterprise organizations.

```hcl
resource "anthropic_beta_claude_tag_slack_workspace" "main" {
  id       = var.workspace_id
  settings = {}

  lifecycle {
    ignore_changes = [settings.instructions]
  }
}
```

**On `id`.** Confirm that `var.workspace_id` holds the `slws_` Claude Tag ID. Slack's own IDs belong in the `slack` argument of the channel resource, `anthropic_beta_claude_tag_slack_channel`, and this resource doesn't identify a workspace that way.

**On `settings = {}`.** This is the blocking issue. An empty `settings` clears `enabled`, `instructions`, `model`, `environment_id`, and `guest_policy`, and the stored values can't be retrieved afterward. For a workspace resource, the first apply always clears whatever is left out.

**On `ignore_changes`.** The author expects this line to protect the existing instructions. It keeps edits made outside Terraform on later applies, but it does nothing on the first apply, which would still clear `instructions`.

**On the plan output.** The plan will warn that settings are being cleared without showing what they contain. Import the workspace before applying, so the stored values are visible and can be kept.

**On `guest_policy`.** If the import shows `restrict`, declare it, since clearing that value can let Claude answer with a Slack guest in the channel. Don't paste the API's object shape into HCL. The Terraform form differs, and the Terraform Registry entry for `anthropics/anthropic` lists the resource's arguments and attributes.